Yuki upgraded her app's SDK package to v0.3.301, but her server still points `pathToClaudeCodeExecutable` at a `claude` binary installed separately some time ago. Attaching a plugin folder mid-session appears to succeed, yet the new plugin is never in the returned list.

The binary's version is a cause worth checking early. The `addPlugins` option of `reloadPlugins()` in the TypeScript Agent SDK needs both Agent SDK v0.3.301 or later and Claude Code v2.1.301 or later. A Claude Code executable older than v2.1.301 ignores `addPlugins` and reloads only the plugins the session already had, so the folder is missing from `result.plugins`.

Yuki can confirm this by reading `claude_code_version` on the init message. If it shows a version below v2.1.301, she runs an executable at v2.1.301 or later and then passes the folder in `addPlugins`.